**Q: Do I really have to build JSON just to say no to an MCP server's question in Claude Code? I'm new to shell scripting and would like something shorter.**

You can skip the JSON. An `Elicitation` hook, which Claude Code runs when an MCP server asks for user input, declines the request by exiting with code 2:

```bash
#!/bin/bash
exit 2
```

The MCP server receives the same `decline` that it would get from a hook printing `"action": "decline"`. One thing to watch as the script grows: when a hook exits with code 2, Claude Code ignores any `hookSpecificOutput` that the same hook printed. A script that prints an `accept` and later exits 2 therefore declines the request.